**Finding your way around an inherited database account**

A freelance developer, Imani, has taken over a client's booking app. The previous contractor left no documentation, so she doesn't know what databases exist on PlanetScale or how they are structured. She wonders whether Claude can be given a way to look these things up.

The PlanetScale connector in the Claude marketplace includes seven tools for listing and retrieving resources. Three of them list:

```
planetscale_list_organizations
planetscale_list_databases
planetscale_list_branches
```

Four of them retrieve:

```
planetscale_get_organization
planetscale_get_database
planetscale_get_branch
planetscale_get_branch_schema
```

Organizations, databases and branches each have both a list tool and a get tool, and the schema of a branch has its own get tool. That last one, `planetscale_get_branch_schema`, addresses Imani's question about structure. She adds the connector through "Add to Claude" at claude.com/marketplace/plugins/planetscale-connector.